The stock records behind a bakery's reorder automation have become untidy. Amara, who manages purchasing, needs a new table for suppliers, a clearer name for an old table, one obsolete column removed, a mislabelled column fixed and this week's deliveries entered.

Her records sit in n8n data tables, which the n8n plugin for Claude can search and manage through seven tools. At the table level, `search_data_tables` searches for tables, `create_data_table` makes a new one and `rename_data_table` changes a table's name. Three tools handle columns: `add_data_table_column`, `delete_data_table_column` and `rename_data_table_column`. Rows are added with `add_data_table_rows`. Amara's supplier table comes from `create_data_table`, the obsolete column goes with `delete_data_table_column`, the mislabelled one is corrected with `rename_data_table_column`, and the deliveries go in through `add_data_table_rows`. She can ask for each in conversation, since the plugin connects Claude directly to her n8n instance.